Connectors for Anthropic's knowledge-work-plugins sales plugin are grouped by category, with examples in each. CRM examples are HubSpot, Close and Salesforce, which enable opportunities, accounts, contacts and record updates. Email and calendar examples are Gmail, Google Calendar, Calendly and Microsoft 365, which enable customer threads, drafts, meetings and booking. Chat examples are Slack and Microsoft Teams, which provide team context and allow summaries to be posted to channels.